The usage allowance in Claude for Government treats a canceled response differently from a failed request. When a user cancels or closes a response while Claude is still writing it, that message counts against the allowance anyway. When a request fails because of a problem on the service side, and the failure happens before Claude starts responding, the allowance that the request would have used is given back to the user automatically.